**Can't find a separate Bedrock crate from Anthropic for Rust. What am I missing?**

Amazon Bedrock support is a Cargo feature of the `anthropic` crate, switched on when you add the crate. The setup is two commands, the second of which adds `tokio` with its `macros` and `rt-multi-thread` features:

```bash
cargo add anthropic --features bedrock
cargo add tokio --features macros,rt-multi-thread
```

Check which model you plan to call before sending requests. The Rust SDK has no version older than API version `2026-10-21`, and Claude models numbered 4.6 or lower don't support that version on Bedrock. For those models, set the client's `anthropic-version` header to `bedrock-2023-05-31`.